**What do I install to define tools for the TypeScript tool runner?**

*Claude TypeScript SDK, tool runner. Which helper, which import, any dependencies?*

The recommended helper is `betaZodTool()`. It belongs to the tool runner, the beta SDK feature that handles the loop of tool calls and tool results for you. The helper describes each tool with a short schema written in Zod, a TypeScript library for declaring and validating the shape of data. It needs Zod 3.25.0 or later, and a fresh install meets that requirement:

```bash
npm install zod
```

Then import the helper and Zod:

```typescript
import { betaZodTool } from "@anthropic-ai/sdk/helpers/beta/zod";
import { z } from "zod";
```

The Zod schema replaces a handwritten JSON schema, and it also validates the input Claude sends.